Structured workflow instructions for an agent can be packaged as a directory of files whose minimum content is one `SKILL.md`. Such a directory is a skill in the Agent Skills format. To deliver one from a Model Context Protocol (MCP) server, the accepted design uses the existing Resources primitive and lays a convention over it. That convention is the MCP Skills Extension, set out in SEP-2640, a proposal created on 2026-04-23 that is now Final and preserved as a historical record.